**Configuration checks and script checks for Claude Code hooks**

In the workflow of the plugin-dev toolkit (anthropics/claude-plugins-official), an author writes a hook script and then adds it to a configuration file called `hooks.json`. The toolkit's hook-development skill supplies a checker for each part.

On the configuration side, `validate-hook-schema.sh` confirms that the file is valid JSON and that required fields are present. It verifies that hook event names are valid, that hook types are proper (command or prompt), and that timeout values fall within valid ranges. It also detects hardcoded paths and checks prompt hook event compatibility.

On the script side, `hook-linter.sh` looks for a shebang, for `set -euo pipefail`, and for reading of stdin input. It reviews error handling, exit code usage and whether errors go to stderr. Its remaining checks are variable quoting (which prevents injection), input validation, hardcoded paths and long-running code. Hardcoded paths appear on both tools' lists.

This division shows up in the troubleshooting advice of the scripts' README. For a hook that does not execute, the README says to confirm that the script has a shebang (`#!/bin/bash`), that it has been made executable (`chmod +x`), and that the path given in `hooks.json` is correct, using `${CLAUDE_PLUGIN_ROOT}`. Shebang presence is one of the linter's checks, while the path is a configuration matter.

Timeouts also touch both parts. The README's suggestions for a hook that times out are to reduce the timeout in `hooks.json`, optimize the script's performance and remove long-running operations. The validator checks timeout ranges in the configuration, and the linter detects long-running code in the script.